**Owner and membership admin: roles outside the Admin API's reach**

Owner and membership admin are administrative roles in a Claude Enterprise organization, and they are assigned in claude.ai organization settings. The Admin API cannot grant them. Its assignable set consists of two values, `user` and `managed`, and that limit is the same whether a request creates an invite or updates the role of an existing member.